Priya runs customer support for a small software company and has Claude, through Claude Tag, in two Slack channels: #support-escalations and #team-social. She wants Claude to behave differently in the escalations channel and leave the other alone, but she can't find where per-channel behavior is set.

The place she needs is the Configure page. In Claude Tag, which is Claude working inside Slack, each channel has a page where you tailor how Claude behaves in that channel. To reach it, Priya finds any reply Claude has posted in #support-escalations, looks at its footer, and clicks the **Configure** link. The page that opens is for that channel.

The page is on claude.ai, so she must be signed in to her Claude organization to edit it. If an admin has restricted editing, it will be read-only for her as a member.